**Personal key vs. service account key: which survives a team change?**

*A nightly job runs on a teammate's personal Claude API key, and she's moving off this workspace soon. Will it break, and what would be sturdier?*

It will break. On Claude Platform, a personal API key stops working in a workspace shortly after its user is removed from that workspace.

A service account key suits the job better, because it keeps working even if the user who created it is removed. It has a parallel condition, though: a service account key stops working in a workspace shortly after the service account itself is removed from that workspace. Keep the service account in the workspace, and move the job before your teammate's removal.